Setting `attribution` to `false` in Claude Code turns off three things at once: the commit trailer, the pull request text, and the session link. This value requires Claude Code v2.1.281 or later. Earlier versions reject `false` here, and they skip the entire user, project, or local settings file that contains it, not just the one key.

```json
{
  "attribution": false
}
```